**TRES setting categories: Dashboard & Features to Platform Collection**

The `tres-settings-management` skill, in the TRES Finance plugin for Claude Code, explains these five setting categories as follows:

- **Dashboard & Features**: which UI features are enabled (pivot tables, vesting, payments, multi-entity).
- **Staking**: staking rewards tracking and position management.
- **Reconciliation**: cross-org and subsystem reconciliation behavior.
- **Reports**: scheduled report timing, format and content.
- **Platform Collection**: which blockchains and exchanges are enabled, with their sync boundaries and filters.